The `content` field is mandatory, and can't be empty, on any failed `tool_result` in the Claude Messages API. A result counts as failed when it has `status: "failed"` (the async tools field) or `is_error: true`. If `content` is absent or empty, the API answers with the 400 error ``content cannot be empty if `is_error` is true``. Fill the field with a statement of what failed:

```json
{
  "type": "tool_result",
  "tool_use_id": "<id of the tool_use block>",
  "status": "failed",
  "content": "The build failed: the config file was not found."
}
```